**A long session expires from its oldest end**

Picture a Cowork session on a Claude Enterprise user's machine with inference calls on Monday, Wednesday and Friday. When Monday's call passes the retention period, the Compliance API still returns the session, but the reported start becomes Wednesday's call while the last activity remains Friday's. After Friday's call ages out too, the session stops appearing. This happens because retention is applied to each captured Claude API call individually. The shifting start is the `created_at` field (earliest retained call), and the unaffected end is `updated_at` (most recent call), both in UTC.